On her laptop, a developer of a library catalog assistant has default AWS credentials for a personal sandbox account. The library's agents live in a different account on Amazon Bedrock, and she worries that Terraform might act in the sandbox by accident.

For Claude Managed Agents on Amazon Bedrock, the Anthropic Terraform provider signs requests with AWS credentials and compares their account with `aws_account_id`. It stops unless they match, so her sandbox credentials bring the run to a halt.

The credentials come from one of two places: the default AWS credential provider chain, or the AWS profile named in `aws_profile`. Naming the library's profile lets her leave her defaults alone:

```hcl
provider "anthropic" {
  platform       = "bedrock"
  aws_region     = "us-east-1"
  aws_account_id = "123456789012"
  aws_profile    = "library"
}
```

The argument is `aws_profile`; the provider's `profile` argument isn't available on this platform. She also keeps `AWS_BEARER_TOKEN_BEDROCK` unset, because the provider stops when it is set.